**One codebase, many clouds: which Claude models keep refusal fallback everywhere?**

*We ship a library that customers point at whichever platform they use, so I need defaults that hold across all of them.*

Choose from Claude Opus 5.5, Claude Opus 5, Claude Sonnet 5.5 and Claude Haiku 5.5. Those four support client-side fallback, the SDK middleware that retries a refused request on the next model in your list, on every platform that offers the feature. That means the Claude API, both Claude Models on Google Cloud options, Amazon Bedrock, Amazon Bedrock (bedrock-runtime), Claude Platform on AWS, and Microsoft Foundry hosted on either Anthropic or Azure. Every other supported model is missing from at least one platform's list. The feature is in beta throughout and applies only to the Messages API.